Managing who belongs to an RBAC Group comes down to three tasks: seeing the current members, bringing a User in, and taking a User out. The Claude API has one beta organization endpoint for each task. Listing uses the `GET` method, adding uses `POST`, and removing uses `DELETE`. These are the RBAC Group members endpoints, named in the same order List RBAC Group Members, Add RBAC Group Member and Remove RBAC Group Member.